**Q: I assumed competitive-brief was purely a sales tool for making battle cards. Is that all it's for?**

No, battle cards are only one of its intended uses. The competitive-brief skill, which belongs to the product-management plugin in Anthropic's anthropics/knowledge-work-plugins repository, names several situations in its description. It is meant for informing product strategy or feature prioritization, for building sales battle cards, for preparing board or investor materials, and for deciding where a product should differentiate and where it should simply achieve parity with competitors. A product manager choosing what to build next and a team assembling a board deck are both within its stated scope, alongside salespeople preparing for competitive deals.